Isolation in the `cma-sandboxes` Helm chart for Claude Managed Agents (beta) has several parts. Every sandbox pod runs under gVisor and sits behind the network policies that the chart installs. Each pod also has a filesystem and resource limits of its own. The environment key is held by the dispatcher alone, the component that polls the work queue and creates a pod per session.